Claude connects directly to research data platforms such as Benchling, a system that holds electronic lab notebooks, protocols and study data. With that connection in place, a researcher queries complex experimental data in natural language, phrasing the request the way they would put a question to a colleague. A request such as "Summarize the study designs for ST042 and ST043 and how they're different" is enough for Claude to retrieve the relevant records from the platform.